**`status.removal_started` set to `true`**

`status.removal_started` is a field on an External Storage, Anthropic's record of a customer-owned Amazon S3 bucket in Enterprise Frontier Safeguards (EFS, beta). When the bucket is `draining` (detached from all workspaces) and the field is `true`, send the Admin API delete again every few minutes until it succeeds. That can take about 30 minutes. Contact your Anthropic account team if the delete is still refused after an hour. A 503 error means that nothing changed, so try again later.